Long context pricing applies higher prices to long prompts sent to Claude Haiku 5.5. It matters because the model's context window has grown to 1M tokens from the 200k of Claude Haiku 4.5. No code change is needed to use the larger window on the Claude API, but a developer who plans to fill much of it should account for the higher billing of long prompts.